The Claude Code extension for VS Code is not limited to programming. It serves people who are writing documentation or notes as well as people writing code. In each case Claude works with the files in the project, which it can read, create, and edit from the extension's chat panel next to those files.